**`BetaFileScope` (Claude API, beta Files API)**

`BetaFileScope` is an object defined in the Claude API's beta Files API. It has two fields. The first, `type`, gives the type of scope, and its value is `"session"`. The second, `id`, is a string holding the ID of the scoping resource, for example the session ID.

```text
BetaFileScope object
  type: "session"
  id: string
```